**Can someone unpack this LINQ chain from a Claude C# example? The `is { } contact` part especially.**

```csharp
if (response.Content.Select(block => block.Parsed()).OfType<ContactInfo>().FirstOrDefault() is { } contact)
{
    Console.WriteLine(contact);
}
```

The `response` comes from `client.Messages.Create<ContactInfo>()`, the generic overload for structured outputs (JSON replies that follow a schema derived from your type). The Claude C# SDK parses each text block of that response back into `ContactInfo`. `Select(block => block.Parsed())` collects the parsed value from every content block, `OfType<ContactInfo>()` keeps only the `ContactInfo` values, and `FirstOrDefault()` takes the first one. The pattern `is { } contact` succeeds only when a value was found and binds it to `contact`, so the body is skipped if there is none.